**Confirming that new users can sign up through Claude**

To see what a first-time user gets once Anthropic has enabled the sign-up dialog box for your Claude connector, start from a clean state. The browser is logged out of your product, and the Claude account is on a Free, Pro, Max, or Ultra plan, lacks your connector, and has no account with you. Adding the connector from its listing and choosing **Continue with Claude** should lead through the same pages as the claude.ai test page did. This check is the test from your listing for sign-up from your connector, a beta feature of signing in with Claude.